**Who is the Send plugin for Claude meant for? Only salespeople?**

Sales is just one of seven groups. Send publishes HTML created in Claude as a sharable link, and its Claude marketplace listing addresses these intended users in order: sales and sales engineers (counted together as one group), founders, consultants, agencies, educators, real estate professionals and creators. Each group gets its own line of suggested work in the listing, such as lesson plans for educators, leases for real estate and newsletters for creators. Sales and sales engineers simply come first in that sequence.